**Three signals in a server-side fallback response**

Server-side fallback (beta, Claude Messages API) leaves three traces when a fallback model answers a refused request:

- The top-level `model` field names the model that answered.
- A content block of type `fallback`, with `from`, `to` and `trigger`, marks where one model handed over to the next.
- `usage.iterations` includes an entry of type `fallback_message`, showing that a fallback model ran.

The feature is requested with the `fallbacks` field and the `server-side-fallback-2026-07-01` beta.